The recommended Claude Cowork prompt for building a /manager-review skill is run with the working folder of cycle documents, such as People/perf-cycle, selected:

```
Help me build a /manager-review skill for our managers. The skill should walk a manager through gathering input, scoring against our competencies, and drafting the review in our template. It should quote our rating definitions verbatim and never invent criteria that aren't in the framework.
```

It asks for a reusable skill, sets the order of the steps and limits the criteria to the company's framework.